Leila administers the GitHub repositories of a small online bookshop. Her developers are supposed to ask for a security check on every pull request, yet half of them forget, and she is tired of sending reminders.

Claude Code offers automated security reviews through GitHub Actions, and once the action is installed and configured it reviews every pull request for vulnerabilities when that pull request is opened. Setting it up takes Leila three steps:

1. She goes to the repository's GitHub Actions settings.
2. She follows the step-by-step installation guide at https://github.com/anthropics/claude-code-security-review.
3. She configures the action according to her team's security requirements.

From then on the check no longer depends on anyone's memory. Her team should keep its manual code reviews, because the automated review complements them and is not a replacement.